**Template: asking your Anthropic account team to confirm an offering's classification**

Send a message like this one before going live when you can't tell whether an offering built on Claude is promptable or non-promptable. Promptable means that your own customers (end customers) give Claude open-ended instructions and get open-ended output. Non-promptable means that the instructions, the output, or both are reliably limited. The question is relevant when you offer end customers Enterprise Frontier Safeguards (EFS) or, on certain models, zero data retention (ZDR). It is most pressing if you hope to serve end customers who aren't eligible, if the product uses Claude in more than one way, or if you plan to change what people enter or see.

> Subject: Classification of our [offering name] before launch
>
> What end customers can enter: [typed requests, buttons, options, or supplied content]
>
> What end customers see: [Claude's text as written, or only results that our product allows]
>
> How we enforce the limit: [the guardrails in our product]
>
> What we offer and where: [EFS on Claude Platform, EFS on a cloud platform, or ZDR]
>
> We are treating the offering as promptable until we hear from you.

The first three lines are the details to describe to the account team. The closing sentence states the required interim position: without an answer, the offering is handled as promptable.

The fourth line helps because, for a non-promptable offering, who has to be eligible depends on what you offer and where. For ZDR, ask the account team how the eligibility check applies. For EFS on a cloud platform, which includes Claude Platform on AWS, begin with the requirements for each kind of offering.